No progress on the very first tool call of a session? On a self-hosted Claude Managed Agents server, one possible reason is the environment you selected. A blank agent's built-in tools, `bash` included, need a worker, and the call waits when no worker is polling that environment. Ask an administrator, the role that creates environments, to open that environment's **Workers** tab in the web console.